**Q: Can I undo an MCP server rename? And could I give the old name to a new server instead?**

You can undo it, but don't recycle the name. In Claude Desktop on 3P (third-party), renaming an entry in `managedMcpServers`, the list of MCP servers that your organization pushes to users, makes users' on/off choices and tool permissions start over. Setting the entry's `name` back to its previous value restores those choices and permissions. Assigning an old name to a different server is a mistake, because the new server can inherit the choices that users made for the old one. Give a new server a unique name that you have not used before.